A `PreToolUse` hook that returns `ask` for one of Claude's file tools behaves differently by version in the Claude tab of Claude Desktop on 3P. In Claude Desktop 20.10192.0 or later, the user gets an approval prompt that shows the hook's reason. Earlier versions refuse the step without asking the user. One exception remains in the newer versions: Claude Desktop still refuses the step when a scheduled task runs at its scheduled time.